The Claude Tag API (beta, Claude Enterprise organizations only) does not try a secret against the outside service when you add a credential to a Claude Tag Bundle. Testing is a separate step that happens in Slack. Wait about a minute after creating the credential, open a channel where the Bundle is attached, and ask Claude to use the service.